"Revoke the old CA and the setup token" is the third and last step of switching a Claude Enterprise MCP tunnel to a certificate authority (CA) that setup added. The old CA is revoked only when the tool call test passes. The step follows the "Revoke an unused certificate" procedure, where you list the CA fingerprints that the tunnel's installs use, and the old CA is the one missing from that list. Revoking a CA makes requests fail immediately on any install that still uses it, until an Owner adds it again or you replace it.